**Five minutes total, then give up. How?**

*Polling Claude Managed Agents events from Python. I need an overall cutoff.*

You have two options. The first is to compare `time.monotonic()` with a deadline at the loop level and exit explicitly:

```python
import time

deadline = time.monotonic() + 300
while True:
    if time.monotonic() > deadline:
        raise TimeoutError("stopped polling")
    events = client.beta.sessions.events.list(session_id=session.id)
    if turn_is_over(events.data):  # your own check
        break
    time.sleep(2)
```

The second is to wrap the work in `asyncio.wait_for()`, where `poll_session` is a coroutine function that you write:

```python
await asyncio.wait_for(poll_session(), timeout=300)
```

HTTP read timeouts can't serve as this cutoff. `timeout=(5, 60)` in `requests` and `httpx.Timeout(120)` in `httpx` are per-chunk limits that reset on every byte, so a trickling response never trips them.